Ninety minutes into a job, a car-parts marketplace's listing cleaner shows no error and no progress. It runs a Claude Managed Agents (beta) session with dynamic workflows, in which the agent starts workflow runs for work with many pieces. The last event logged was an `agent.mcp_tool_use` whose `evaluated_permission` is `ask`.

That value means the call paused for confirmation. It appears under `always_ask`, or under `auto` when no determination was made, and on any of three event types: `agent.tool_use`, `agent.mcp_tool_use` and `agent.custom_tool_use`. The pause lasts until the client answers, so a loop with no branch for `ask` leaves the call waiting indefinitely. The event loop needs a case such as this one, in the Python SDK:

```python
match event.type:
    case "agent.tool_use" | "agent.mcp_tool_use" | "agent.custom_tool_use" if event.evaluated_permission == "ask":
        answer_confirmation(event)  # you write this: send an allow or a deny
```

The branch denies when nobody is attending, and it never allows every call.